Porting an airline's baggage-claim assistant from Python to other languages, a developer copies the error-logging line as is, expecting the failed call's identifier under the same name everywhere. The names differ.

When the Claude API returns an error response, the SDK error carries the request ID, the unique value from the `request-id` header that support asks for. Each SDK spells the accessor its own way:

| SDK | Accessor on the error |
| --- | --- |
| Python | `request_id` |
| Ruby | `request_id` |
| TypeScript | `requestID` |
| C# | `RequestID` |
| Go | `RequestID` |
| Java | `requestId()` |
| PHP | `getRequestID()` |
| Rust | `request_id()` |

Capitalization matters: TypeScript ends in uppercase `ID`, while Java uses `Id`. The Java, PHP and Rust forms are calls written with parentheses.